Building lists of companies and people and keeping saved searches are two activities with dedicated tools in one Claude marketplace plugin. For lists there are `create_list`, `delete_list`, `get_lists` and `get_list_items`. For saved searches there are `create_saved_search` and `delete_saved_search`. These six tools belong to Specter, the plugin listed under "Company discovery & research" that brings Specter's proprietary data and live signals into Claude.